**Which shared settings in commerce-agents end up in the prompt?**

The shared config class is `BaseAgentConfig`, in `commerce_common/config.py` of Anthropic's anthropics/commerce-agents repository. Five of its fields are what the commerce-prompt-caching skill calls prompt bytes, meaning they render into the static system text or the tool list:

- `brand_name`
- `assistant_name`
- `brand_voice`
- `enable_web_search`
- `close_on_presentation`

Since the static text and the tools form the start of the cached prefix, the skill counts a change to any of these five as a redeploy, with a cache miss on the next request. Renaming the assistant or switching web search on is that kind of change. The shopping and merchant role configs add their own prompt-byte fields beyond these five.